**Our in-process server in the Claude Agent SDK started with three custom tools and now has dozens. What's the intended way to scale this?**

Tool search is the Claude Agent SDK feature for this situation. It defers loading your tools until Claude needs them, so they are loaded on demand. It is the feature to look at once a server built with `create_sdk_mcp_server` (Python) or `createSdkMcpServer` (TypeScript) reaches dozens of tools.

Tool search is on by default. If you print the tool calls Claude makes during `query()`, you may therefore see a `ToolSearch` call among them. That call is Claude loading the deferred schema of one of your tools, the schema being the declaration of the arguments that the tool accepts.